Expecting a validation complaint, a QA engineer at a tutoring marketplace submits a request with a deliberately wrong value to the tool that edits Claude's Slack configuration. A "not found" answer comes back, and the wrong value is never mentioned.

The fixture used a Bundle ID that doesn't exist. In the Claude Tag API, a beta for Claude Enterprise organizations, a Claude Tag Bundle's ID starts with `capp_`, appears as `id` on the Bundle and fills `{bundle_id}` in paths. A valid Bundle ID returns `404` when the Bundle doesn't exist or belongs to another organization, and a well-formed request gets this `404` even if it has other errors.

To exercise the other error, the test must use a `capp_` ID from a real Bundle in the key's own organization. An ID that isn't a valid identifier returns `400`.